**Downloading session outputs on self-hosted Claude Managed Agents**

Session outputs are the files that an agent writes under `/mnt/session/outputs` and that clients download through the Files API, in preview on self-hosted servers. The session may become idle while the server has yet to store them, and they're deleted along with the session. Collecting all of them takes three steps after the agent's turn ends: wait for the outputs to sync, check for errors, and then list and download the files. These requests need the `self-hosted-files-2026-12-09` beta.